Sensitivity analyses for the primary efficacy endpoint, in Anthropic's clinical-trial-protocol skill (anthropics/healthcare), come in four kinds: per-protocol, complete case, alternative missing data methods, and unadjusted. On multiplicity, meaning the handling of several hypothesis tests, the skill's general approach applies no adjustment to the primary endpoint. That changes when a trial has multiple primary endpoints: the protocol must then specify a multiplicity adjustment method or a hierarchical testing order.